**Jumping from the terminal to the app window**

Leila, a technical writer, navigates to her docs folder in the terminal but prefers working in the Claude Desktop app. She wants a single command that opens the app on the folder she is already in.

Claude Code's `--desktop` flag opens the Claude Desktop app on the current directory and exits without starting a session in the terminal:

```bash
claude --desktop
```

With a Claude subscription, she can open an existing session in Desktop by adding `--continue`, or `--resume` with a session ID:

```bash
claude --desktop --continue
```

Beyond that, `--desktop` takes no prompt and no other flags except `--verbose` and the `--debug` flags. It requires Claude Code v2.1.285 or later, and the `/desktop` requirements for supported platforms, sign-ins, and their minimum versions also apply.